Dozens of times a day, Claude Code stops to ask Sofia whether it may run her linter or her tests, and she approves every time. She would also prefer that it leave her `.env` files unread.

Permission rules in Claude Code's user settings file cover both wishes. Each entry under `permissions` is a rule that names a tool and what it may do. Sofia adds this to `~/.claude/settings.json`:

```json
{
  "permissions": {
    "allow": [
      "Bash(npm run lint)",
      "Bash(npm run test *)"
    ],
    "deny": [
      "Read(./.env)",
      "Read(./.env.*)"
    ]
  }
}
```

The `allow` rules let Claude Code run the lint and test commands without asking, and the `deny` rules stop it reading `.env` files. The user file applies to her in every project on this machine. The file is strict JSON, so she avoids comments and trailing commas, then runs `/status` to confirm it loaded.